A radio station's C# tool drafts presenter scripts with Claude. To try a feature still in beta, its developer changed only the method call and kept the old imports and message objects. That edit is incomplete, because the Anthropic C# SDK separates beta from non-beta message calls in several places.

| | Non-beta | Beta |
|---|---|---|
| Call | `client.Messages.Create` | `client.Beta.Messages.Create` |
| Namespace | `Anthropic.Models.Messages` | `Anthropic.Models.Beta.Messages` |
| User message | `UserMessageParam` | `BetaUserMessageParam` |

A beta request also carries a `Betas` list naming the feature's flag. Each namespace defines its own `MessageCreateParams`, so he must use the one that matches the client path he calls. The converted request looks like this, with `<beta-flag>` standing for the real flag:

```csharp
using Anthropic;
using Anthropic.Models.Beta.Messages;

AnthropicClient client = new();

var response = await client.Beta.Messages.Create(new MessageCreateParams
{
    Model = "claude-opus-5-6",
    MaxTokens = 4096,
    Betas = ["<beta-flag>"],
    Messages = [ new BetaUserMessageParam { Content = "Introduce the morning show." } ],
});
```